**Worked example: the same environment, a PHP client and a Ruby client**

A host runs one PHP job and one Ruby job, both on the Anthropic SDK releases for Claude API version `2026-10-21`. When built with no credential argument, both clients take the first source that is set, in this order: `ANTHROPIC_API_KEY`, `ANTHROPIC_AUTH_TOKEN`, the profile named by `ANTHROPIC_PROFILE`, the workload identity federation variables, and last the active profile on disk. Ruby already used this order. PHP used to put the active profile before the federation variables.

**Case 1: both variables hold values.** The key is first, so both jobs send it. The token is left off the client: PHP's `authToken` property is empty and Ruby's `client.auth_token` is `nil`. Each process also warns once:

```text
Anthropic: ANTHROPIC_API_KEY and ANTHROPIC_AUTH_TOKEN are both set. Using ANTHROPIC_API_KEY.
```

PHP emits it with `error_log()`, and Ruby sends it to standard error with `Kernel#warn`. Unsetting the unused variable ends the warning.

**Case 2: Ruby, with an empty `ANTHROPIC_API_KEY` and a real token.** An empty value in either variable now counts as unset, so the Ruby client moves on and uses the token. Before this release, the empty key hid the token and every source after it.

**Case 3: PHP, with an empty string as an argument.**

```php
$client = new Client(apiKey: '');
```

This is an argument, not a variable, and PHP regards only `null` as not passed. The client does not fall back to the environment, and its requests carry no credential.